To rehearse a rollout, an engineer on a newsletter-drafting product for publishers plans to attach a storage bucket to a live workspace "just to see if it works," treating it as a throwaway test.

Attaching has a lasting effect. In an organization that carries the traffic of customers offered Enterprise Frontier Safeguards (EFS), each of these permanently turns on Access Transparency, the Compliance API record of Anthropic personnel's access to your data, for that workspace:

- turning on EFS
- turning off Anthropic Human Review
- attaching a bucket
- attaching a customer-managed key

Only registering a bucket doesn't turn it on, so the engineer can register ahead of time without triggering it. The rehearsal might also fail, since Anthropic can refuse a bucket or key attachment while Human Review is on. These rules apply on Claude Platform, Claude Platform on AWS, and Claude Models on Google Cloud (Anthropic managed).